A vineyard-management agent checks a weather tool, reasons about the forecast, and then queries a soil sensor tool. To get that mid-task reasoning from Claude Sonnet 4.6, someone once added `interleaved-thinking-2025-05-14` to the betas list. Now the agent is switching from a token budget to `thinking={"type": "adaptive"}`, and the developer is afraid to touch the beta in case the reasoning between tools disappears.

The beta should be deleted. Thinking between tool calls is called interleaved thinking on the Claude API. Under extended thinking (`"enabled"` with `budget_tokens`), it came with a beta and only on certain models. Adaptive thinking includes it without any beta, so it is always possible once the type is `"adaptive"`.

Possible does not mean guaranteed: in adaptive mode Claude Sonnet 4.6 thinks when the request calls for it, with depth set by `output_config.effort`.